Mechanics who troubleshoot one engine fault for forty messages appear, in a garage assistant's metrics, to hit far more reasoning failures than those who finish in five. The developer divides failure entries by Claude API requests and suspects a bug specific to long jobs.

The metric creates that pattern. Claude's prefix check confirms that the conversation before a replayed `thinking` block is unchanged, and one stale block fails again on every later request. An entries-per-request figure therefore only rises with conversation length.

A better report gives the number of conversations that had a first break and the turn where it happened. While `prefix_mismatch_behavior: "drop_block"` is on, the developer should also count, per session, the responses whose `input_transformations` contains a `prefix_binding_mismatch` entry. That response field requires the `thinking-binding-controls-2026-08-01` beta.